Consider a Claude Platform organization with three workspaces, only one of which has Enterprise Frontier Safeguards turned on or has been changed through Enterprise Data Controls (beta) to disable Anthropic Human Review. That workspace gets `anthropic_access` events when someone at Anthropic views its covered data. The remaining two get none, unless they meet a trigger themselves, such as an attached customer-managed key. The exception is an organization where Access Transparency, the feature behind these events, is on organization-wide.